**Q: I want Claude to fill in web forms and hop between tabs. Do I have to give it a whole desktop and let it click around on screenshots?**

You don't need a desktop. The browser use tool (`browser_toolset_20260801`), launched August 19, 2026, works inside a browser viewport. It's a client toolset, and your application hosts the browser that it drives.

Besides screenshot-and-click control, it reads the page itself: the accessibility tree, elements, forms, and tabs. It adds element references, form input, tab management, download reporting, and file upload, which is opt-in. Form input and tab management match your task directly.

At launch on the Claude API, the toolset was available for Claude Fable 5, Claude Mythos 5, Claude Opus 5, Claude Sonnet 5, and Claude Opus 4.8.